**Q: I signed in to Claude Code with my Claude account after updating, and it seemed to be asking for access to my claude.ai plugins. Did I read that right, and is it expected?**

You read it right, and it is expected. Claude Code 2.1.273 changed sign-in with a Claude account so that it also requests access to your claude.ai plugins. The plugin access is requested in addition to what that sign-in already asked for. The change was listed specifically for signing in with a Claude account, so that is the sign-in path where the request for claude.ai plugin access was added.